**The four latency noise rules**

Noise rules decide whether a latency delta in an eval hill-climb on a Claude-powered app counts. A delta must clear all four:

1. The configurations being compared are interleaved.
2. The configuration being kept gets three full passes, and so does the baseline it is compared with.
3. The measuring client and path stay fixed.
4. A result that cannot be distinguished is reported as "can't tell".

They apply when cutting latency is the hill-climbing goal.